**Allowing the Claude Office add-in's request headers in the CORS preflight**

A wildcard is not enough when Claude for M365 sends its gateway token as `Authorization`. The Fetch specification excludes that header from what `*` covers, so it has to be spelled out whenever the manifest contains this setting:

```
gateway_auth_header: authorization
```

More generally, an organization's LLM gateway must tell the browser, in its reply to the OPTIONS preflight, which request headers from the add-in it permits. Examples are `x-api-key`, `authorization`, `content-type`, and `anthropic-version`. The gateway lists them in the `Access-Control-Allow-Headers` response header.